A text editor tool conversation on the Claude API needs two inputs in its first request: the tool itself, and a user prompt that might require examining or modifying files. "Can you fix the syntax error in my code?" is a typical prompt. From there, a supported model such as claude-opus-5-6 assesses on its own what it needs to look at, then uses the `view` command to examine file contents or list a directory.